`/matter-intake` is the command that an inbound triage hands off to in the litigation-legal plugin of Anthropic's anthropics/claude-for-legal repository when a piece of incoming legal correspondence should itself become a tracked matter. The handoff arrives with fields pre-populated. Once the matter is created, its `matter.md` cross-links back to `inbound/[slug]/`, the folder that holds the original item and its triage.